**I maintain a Python wrapper that supports lots of Claude models. Where does `budget_tokens` still work, and what replaces it?**

Adaptive thinking replaces it. For extended thinking on the Claude API, send this on Fable / Mythos 5/5.1/5.2, Opus 4.6 and later, and Sonnet 4.6 and later, instead of a fixed token budget:

```python
thinking={"type": "adaptive"}
```

The status of `budget_tokens` within that group splits in two:

- **Removed:** Fable / Mythos 5/5.1/5.2, Opus 4.7+ and Sonnet 5+. A request that includes it gets a 400 error.
- **Deprecated:** Opus 4.6 and Sonnet 4.6. Use adaptive thinking on these as well.

Claude Haiku 5.5 also returns a 400 for `budget_tokens`. Keep your wrapper's budget code path only for older models that don't use adaptive thinking.